A Claude Code cloud session, which runs a task in a cloud VM instead of on your machine, depends on GitHub. Two operations require it: cloning the repository in Anthropic-hosted environments, and creating pull requests. This dependency is specific to the cloud option. Remote Control, the alternative for long tasks, depends on your computer staying on and the `claude` process continuing to run.